**We keep Anthropic service accounts in one Terraform directory and agents in another. Can they be merged?**

Yes, provided the workspace already exists. On the Claude API, the beta `anthropics/anthropic` provider handles both kinds through two blocks. The unaliased one serves Managed Agents resources, and an aliased one names an organization-level profile for organization resources:

```hcl
provider "anthropic" {
  organization_id = var.organization_id
}

provider "anthropic" {
  alias           = "admin"
  organization_id = var.organization_id
  profile         = "admin"
}
```

Organization resources and data sources then set `provider = anthropic.admin`. When you run Terraform at a terminal, the first block takes whichever `ant` CLI profile is active, so make the workspace login active before planning. A single `terraform apply` can't create a workspace and also manage Managed Agents resources inside it.